To end the sessions of a Claude Enterprise organization's primary owner, that person must do it personally through their claude.ai account settings. Nobody else in the organization can do it, whether from the Members page or through the API. An attempt with the Admin API's beta member sign-out endpoint, `POST /v1/organizations/users/{user_id}/sign_out`, fails with a 400 response whose error code is `cannot_sign_out_primary_owner`.